An engineering enablement team at a robotics company reviews past coding sessions that ran on developers' laptops. Older ones have vanished, and an admin suggests extending the organization's retention setting to bring them back.

Extending it won't help. These are local session transcripts (sessions on users' machines), available through the Compliance API for Claude Enterprise data. Their retention is:

- 6 years by default, controlled by Anthropic.
- The organization's custom conversation retention period, when a finite one is set.
- 30 days in organizations with HIPAA readiness enabled.

A finite custom period applies even when it is shorter than 6 years, and lengthening it later does not restore transcripts that already expired. The team should check which period its organization has, then export each local session transcript that it must keep past that period before the transcript expires.